Self-hosted work items, which belong to a Managed Agents environment, emit no webhook events. The environment itself does appear in Managed Agents webhooks, the signed POST requests that Anthropic sends to your HTTPS endpoint on state changes: `environment.created`, `environment.updated`, `environment.archived` and `environment.deleted` are all supported `data.type` values. The work items have no such types, so an endpoint has nothing to subscribe to for them.